An operations lead has set `sandbox.failIfUnavailable` in her organization's Claude Code configuration. She wonders what that setting does to sessions that run in Anthropic's hosted environment instead of on a laptop, since her team also uses Claude Code in the browser and runs jobs on a schedule in the cloud.

Since Claude Code 2.1.325, Claude Code on the web, cloud scheduled tasks and Cowork cloud sessions start despite `sandbox.failIfUnavailable`. The reason given is that the hosted container has no command sandbox. The setting therefore does not stop these three kinds of session from starting.